**Missing managed server with a configuration error**

An administrator deploys an MCP server to Claude Desktop on 3P, the server doesn't appear, and the app reports a configuration error. The thing to inspect is the server's entry under the `managedMcpServers` key. Built-in servers, which ship inside the app, can omit one field that all other entries must have, and that field is `transport`. A complete remote entry looks like this:

```json
{
  "name": "ticketing",
  "transport": "http",
  "url": "https://tickets.example.corp/mcp"
}
```